**Q: What counts as "stale" for the productivity plugin's update command?**

The triage step of the `update` skill in anthropics/knowledge-work-plugins has Claude review the Active tasks in `TASKS.md`, the plugin's markdown task list, and flag three kinds:

- tasks whose due dates are in the past
- tasks that have been in Active for 30+ days
- tasks with no context, meaning no person and no project

Flagging a task doesn't settle what happens to it. Each one is presented to you for a decision, and the skill gives three options: mark it done, reschedule it, or move it to Someday.